An operations manager at a translation agency reads every output of a Claude workflow herself: the job number, the one-sentence description of the client's request, and a call on whether the tone suits the client. Each prompt change costs her days of rereading.

An eval, a test that models take, can split this among three kinds of grader. The rule is to pick the quickest method that's also reliable and scales. Code fits where an exact check works, such as the job number, and it is the quickest and most reliable option. An LLM judge, a second model that checks answers against a written rubric, fits where two different sentences can both be right, such as the description. People fit where it comes down to judgment, such as the tone, and for specialized, high-stakes work. Human grading gives the best quality but is slow and costly.